**Techniques for writing a better Claude prompt**

A developer looking for concrete ways to improve a prompt for Claude can give it structure with XML tags or use multishot prompting. These are writing techniques: they change the prompt itself and do not measure its results. Both belong to prompt engineering, the craft of prompt writing, alongside many other methods. Checking whether they helped is the job of prompt evaluation, which is automated testing.